Prisma, a plugin for Claude Code, connects to Prisma Postgres databases. Through that connection a user can provision new database instances, run schema migrations, execute SQL queries, analyze data and manage connection strings. Every one of these five operations is carried out through conversational prompts, so the request is phrased as a message to Claude Code.